# Account scope and workspace scope in `aws-external-anthropic` policies

Claude Platform on AWS controls access through AWS IAM, mapping every API route to an action with the prefix `aws-external-anthropic`. Its resource type is the workspace, identified by an ARN:

```text
arn:aws:aws-external-anthropic:{region}:{account-id}:workspace/{workspace-id}
```

Some actions are account-scoped, which means that they apply to the account as a whole. A statement that grants one of them needs `Resource: "*"`, because a workspace ARN does not grant it. The user profile actions, the external encryption key actions, `ListComplianceActivities` and the Safety Cases actions all belong to this category.

`ListWorkspaces`, which authorizes `GET /v1/organizations/workspaces`, is account-scoped too. Its companion for reading a single workspace is `GetWorkspace`, which covers `GET /v1/organizations/workspaces/{id}`.

User profiles follow the `ListWorkspaces` pattern across all six of their actions. On the collection route `/v1/user_profiles`, `CreateUserProfile` covers `POST` and `ListUserProfiles` covers `GET`. On `/v1/user_profiles/{id}`, the methods `GET`, `POST` and `DELETE` require `GetUserProfile`, `UpdateUserProfile` and `DeleteUserProfile` respectively. The sixth, `CreateUserProfileEnrollmentUrl`, authorizes `POST /v1/user_profiles/{id}/enrollment_url`.

`ListComplianceActivities` lets a principal call `GET /v1/compliance/activities` and read the Activity Feed of the Compliance API. That feed is the audit log for the entire organization, access transparency events included, and a workspace ARN has no effect on the action. A correct IAM statement is also not sufficient by itself: until the organization has set up the Compliance API, the route returns an error.